A per-message effort change, where a later message uses a different `output_config.effort` than the one in effect before it, is a 400 on two models while thinking is off. The first is Claude Haiku 5.5 with `thinking: {type: "disabled"}`. The second is Claude Sonnet 5.5 with `thinking: {type: "between_tools"}`, its thinking-off setting, where the Claude API reports an error like this one:

```text
messages.N: output_config.effort 'low' differs from the 'high' in effect before it; ...
```